**Do the cash flow and balance sheet tabs in the initiating-coverage model include forecasts too? I was under the impression that they do.**

They do. In the Excel model built by Task 2 of the initiating-coverage skill, which belongs to the equity-research plugin in Anthropic's financial-services repository, both tabs carry historical and projected figures. The Cash Flow Statement tab is organized around operating, investing and financing activities. The Balance Sheet tab covers assets, liabilities and equity. For each one, the skill tells Claude to include the full statement with all line items, and it rules out simplified or abbreviated versions of the model.